**Q: I figured MCP tools count as non-destructive by default, and you only flag the dangerous ones. Is that how the annotation works?**

It works the other way around. The relevant tool annotation is `destructiveHint`, and the best practices reference in the mcp-builder skill (anthropics/skills repository) gives its default as true. It is a boolean that indicates the tool may perform destructive updates, so the default value says that destructive updates are possible. An author whose tool makes no such updates would have to set the value to false to say so. Annotations such as `destructiveHint` help MCP clients understand a tool's behavior, but they are only hints. They offer no security guarantee, and clients should not make security-critical decisions based solely on them.